The head of a veterinary clinic has posted a job for a nurse, but the posting is thin. It asks applicants nothing, it doesn't state which abilities matter, and the colleagues who will hold interviews have no material attached to the role.

The Teamtailor plugin for Claude covers this job-side work as well as candidate work. It can update job postings in Teamtailor with three kinds of content: screening questions, required skills and traits, and interview kits. The plugin's marketplace listing describes these as "everything a recruiter needs to keep candidates moving toward an offer". Each kind has a matching tool in the plugin's list: `add_job_question` for questions, `add_job_skill_or_trait` for skills and traits, and `add_job_interview_kit` for interview kits. The clinic head can ask in conversation for each addition to the nurse posting, using her existing Teamtailor account.